`sessions.create` is the call with which the Sentry autofix quickstart in anthropics/claude-quickstarts starts a Claude Managed Agents session for each Sentry issue. Five things go into it. The code repository is mounted as a `github_repository` resource. The Sentry MCP credential, of type `mcp_oauth`, is attached through a vault named in `vault_ids`. A dollar budget is set for the session. The kickoff message travels in `initial_events`. Finally, `metadata.sentry_short_id` holds the issue's Sentry short ID and acts as the dedupe key.